An IT lead at a furniture retailer, Hyun-woo, flipped the organization's browser extension toggle on Monday. On Tuesday a merchandiser writes that Claude still does not use her browser when she works in Claude Cowork, and he wonders whether the toggle failed.

It may have worked exactly as intended, because Claude in Chrome and Claude Cowork are managed separately on Team and Enterprise plans. Enabling Claude in Chrome, the extension that lets Claude read, click and navigate websites, lets users use the extension. Whether Claude can use that extension within Cowork is a separate capability setting. The extension also still has to be deployed or installed in each user's browser. Hyun-woo therefore has three things to check: **Enable for your team** under Organization settings > Claude in Chrome, the separate capability setting for Cowork, and whether the merchandiser's browser actually has the extension.